**Sequence: from AI coding adoption to Temper at Datadog**

The description of Datadog's Code with Claude session in San Francisco tells the story of the Temper framework in three stages.

1. **Engineers adopt AI coding tools.** In the four months leading up to the talk, 90% of Datadog's engineers took up AI coding tools for production work. Of that usage, two-thirds was driven by Claude Code.

2. **Reusable tools sprawl.** The coding sessions grew more ambitious. Along the way they produced reusable tools for verification, for debugging and for orchestration, and these spread into one-offs that were unmaintainable.

3. **Datadog builds Temper.** Temper is described as a constrained framework. What it produces are secure, reusable tools, and those tools compound across sessions and teams where the earlier ones had sprawled.

Only the first stage has a stated time span, the four months of adoption. The second stage is tied to the growing ambition of the sessions, and the third is offered as the alternative to the second.

Three points summarize the account as the description gives it. Adoption reached 90% of engineers, with Claude Code behind two-thirds of the usage. The maintenance trouble concerned tools for verification, debugging and orchestration. Temper's claimed result is tooling that is secure and reusable and that compounds across both sessions and teams.